**Incident review: billing halted after a service account was archived**

This example incident concerns an app that uses Linked billing, a beta feature of Claude Platform OAuth in which customers pay for Claude API usage through their own Claude organization.

**What happened.** An administrator was retiring old service accounts, the non-human accounts in the team's Claude organization. One had a vague name, and it was the app's operator service account. Customers were already linked, and archiving the operator stopped all billing as the app.

**Why nothing else took over.** The operator is the only account that can bill an app's linked customers. The team's other product had a working operator, but it couldn't be borrowed, because a service account that operates one app can't operate another.

**What a swap does.** Selecting a different operator has a narrower effect than archiving, though it still breaks something: customers' OAuth tokens stop billing after the change.

**Notes for any future operator account.** Its federation rule, which lets the back end call the Claude API, keeps the default scope `workspace:developer`. The back end needs that scope to create user profiles, check whether customers are linked, and unlink them. One engineer suggested adding `org:admin`, and the team declined because that scope covers the whole Admin API.

**Related hazards found.** The review listed two actions that have no undo:

- Archiving the app's default workspace revokes every OAuth token that runs in it. It must not be archived once a customer is linked.
- Removing the deprecated scope `org:billing_attribution`, if the **Permissions** tab lists it, is permanent.